**Calling List Credentials with curl on the Claude API**

List Credentials, the beta endpoint that returns a vault's credentials, can be called with curl against `api.anthropic.com`. The URL carries the vault's identifier from the shell variable `VAULT_ID`. Three headers accompany it: the API version `2026-10-21`, the beta name `managed-agents-2026-04-01`, and an `Authorization` header holding the API key from `ANTHROPIC_API_KEY` as a bearer token.

```bash
curl https://api.anthropic.com/v1/vaults/$VAULT_ID/credentials \
    -H 'anthropic-version: 2026-10-21' \
    -H 'anthropic-beta: managed-agents-2026-04-01' \
    -H "Authorization: Bearer $ANTHROPIC_API_KEY"
```